**`oidc.groups_claim` (Claude apps gateway)**

`groups_claim` tells the Claude apps gateway which claim of the OpenID Connect id_token carries the user's group membership. It is optional in `gateway.yaml` and defaults to `groups`. Microsoft Entra emits app roles under `roles`, so that is the value to use for reading them. The field accepts either a flat key or, for nested claims, an RFC 6901 JSON Pointer.

```yaml
oidc:
  groups_claim: /resource_access/gateway/roles
```